An admin asking what limits a Claude connector's reach should look at the connector's identity source. If the organization's Claude settings and the connected service's permissions are what govern access decisions, scoping and reachable data, the connector is using Claude-issued auth. That is the beta option of Enterprise-managed auth, for Team and Enterprise plans, in which Claude signs the sign-in for current organization members.